`allowed_hosts` is the list of hosts used with `limited` networking in a Claude Managed Agents (beta) environment. Java and PHP spell it `allowedHosts`, while C# and Go spell it `AllowedHosts`. The list also governs web search and web fetch, although both tools run outside the sandbox. If it contains no hosts, those tools return no pages or search results. An agent that relies on either tool therefore needs the relevant hosts added.